`inferenceModelPricingEnabled` turns on cost estimates on the Usage page of third-party (3P) Claude Desktop deployments. Added in v1.37937.0 (2026-08-25) and off by default, it shows an estimated cost next to token counts, priced at Anthropic list price. Two rate keys adjust the figures: `inferenceModelPricing` supplies per-model rates, and `inferenceModelPricingMultiplier`, a number between 0 and 1, scales every estimate. Those two keys take effect only from v1.37937.1, so estimates in v1.37937.0 use list price.